**Langfuse plugin, CI gating: how does it work?**

The Langfuse plugin for Claude Code supports CI/CD gating through a GitHub Action named `langfuse/experiment-action`, which provides automated quality checks on pull requests. CI/CD refers to the continuous integration and delivery pipeline that runs on code changes. One of the plugin's skills configures these experiment gates, whose purpose is automated regression checking. Langfuse is an open-source LLM engineering platform for tracing, prompt management and evaluation. To have Claude set up a gate, ask in plain words, for example "Add a Langfuse experiment gate to my CI pipeline".